Windows users whose Claude Code searches or `@file` mentions aren't finding files can install their own `ripgrep`, since the copy bundled with Claude Code may not run on their system. Open PowerShell and install it with `winget`, using the package identifier `BurntSushi.ripgrep.MSVC`; the full command is `winget install BurntSushi.ripgrep.MSVC`. Then tell Claude Code to use the installed version by setting the variable `USE_BUILTIN_RIPGREP` to the value `0`.